A pool maintenance company brings in subcontractors for ninety days at a time, and Claude gets scheduling tools in each crew's Slack channel until the contract ends. The developer's database row holds only the tool set's ID, which won't be enough on day ninety.

In the Claude Tag API (beta, Claude Enterprise organizations only), the tool set is a Bundle, and each attachment of it to a channel or workspace is a Bundle target. The attach call returns that target, and its `btgt_` ID is `target.id` in Python:

```python
client = anthropic.Anthropic()
bundle_id = "capp_011CZkZjLP1cWxj5EtMmdgbq"

target = client.beta.organization.claude_tag.bundles.targets.create(
    bundle_id,
    target={
        "type": "slack_channel",
        "slack_channel_id": "slch_011CZkZmRt4vNq8sHbYw2KdX",
    },
)

print(target.id)
```

Detaching later takes two IDs: the target's and the Bundle's `capp_` ID. The developer adds a column and saves both for each crew.